Cache reads of 187,360, 187,396 and 187,654 tokens on turns 2, 3 and 4 of a conversation differ by 36 and then 258, exactly the number of tokens written to the cache on the turn before each increase. Whatever one request read and wrote became what the next request read. The figures were logged with `claude-sonnet-4-5` in the Claude Cookbook on August 14, 2024, where the `cache_control` marker shifted to the latest user message each turn. That arrangement in the Claude API is known as incremental prompt caching.